GoPlus AgentGuard, a security plugin for AI agents in the Claude plugin marketplace, lists seven MCP (Model Context Protocol) tools:

```
skill_scanner_scan
registry_lookup
registry_attest
registry_revoke
registry_list
action_scanner_decide
action_scanner_simulate_web3
```

The names fall under three prefixes. One tool begins with `skill_scanner_`, four begin with `registry_`, and two begin with `action_scanner_`. The listing gives the tool names without describing their parameters.